Members of an online book club join through a web page that Hana wrote with the Zoom Video SDK for Web. People are in the session, but their faces don't appear on the page, and she also needs to take a tile away when someone is done.

Video is put into the page's DOM with the Stream method `attachVideo(userId, quality, element?)`. It takes the participant's user ID, a quality level and an optional element, and it returns `Promise<VideoPlayer>`. The reverse call is `detachVideo(userId, element?)`, which detaches the video and returns `Promise<VideoPlayer | VideoPlayer[]>`. Her cleanup code therefore has to accept either a single player or an array of them.

```typescript
const stream = client.getMediaStream(); // after join
const player = await stream.attachVideo(userId, VideoQuality.Video_360P);
const detached = await stream.detachVideo(userId);
```